An engineer at a Claude Enterprise hospitality group wrote a report that shows, for each company-owned add-on, the company-wide rule followed by the rules for individual staff groups. For one add-on the script crashed because it found group rules but no company-wide one.

The response was correct. List Plugin Installation Settings (`GET /v1/organizations/plugins/{plugin_id}/installation_settings`, part of the Claude API's Plugins API) returns two kinds of entries for an organization-owned Plugin: the Plugin's own organization-wide setting and each RBAC Group's own setting. The organization-wide entry is left out while the Plugin inherits the default of its marketplace.

The report should therefore treat an entry with `"type": "organization"` in `target` as optional. When it is missing, the engineer can label the Plugin as following its marketplace's default and go on to print the RBAC Group entries.